Seven Claude SDKs offer the beta tool runner, which executes tools on Claude's behalf and tracks conversation state: Python, TypeScript, C#, Go, Java, PHP and Ruby. Rust is not among them. A Rust application that needs to run a tool, transform its output or attach caching metadata to a result has no runner object to configure or hook into. It performs those steps in its own code by following the manual tool-use loop.